**Timeline of a Chain 5 run in the claude-for-manufacturing plugin**

Chain 5 of Anthropic's claude-for-manufacturing plugin follows a supplier-caused escape (nonconforming parts reaching a customer) through to a request for quote (RFQ) to an alternate source. Three timestamps instrument it, not two, and the supplier-caused flag contract assigns each one.

**First stamp: `escape_detected_at`.** The `ncr-writeup` skill stamps it, and it is carried forward from the `ncr.md` contract into the flag. It is required when `escape_occurred` is true, and it opens the measurement window.

**First segment: detection and investigation.** `ncr-writeup` owns detection and containment, and `root-cause-capa` owns the investigation.

**Middle stamp: `determination_made_at`.** `root-cause-capa` writes this required stamp when it raises the supplier-caused flag. The contract warns that it is "the field most likely to be dropped and the one that cannot be recovered", because it marks where investigation time ends and handoff time begins. If it goes missing, both segments merge into one number, and the dead time that the chain eliminates disappears behind an investigation that legitimately takes weeks.

**Second segment: the sourcing handoff.** `supplier-quote-request` owns this stretch.

**Third stamp: `rfq_issued_at`.** `supplier-quote-request` records it in its own sourcing record, which closes the window. The stamp is kept off the flag on purpose: that skill consumes the flag, and writing back into a received payload would reverse the direction of flow that the contract is built on.

The span from the first stamp to the third is the chain's headline metric, time from escape to alternate-source RFQ issued. The flag itself holds only the two stamps that exist at the moment it is emitted.